**Q: I need to shortlist Claude tiers for a cost search without running them yet. What goes into the estimate?**

That step is the cost-plausibility screen, and it projects each candidate tier's low-effort cell at matched effort. Multiply the tier's token prices by a low-effort billing texture, meaning the token-usage profile of your workload at low effort. The round-0 diagnostic, the workload check before the model × effort grid, already bought that texture by running the old model at a different effort. If all you have is the texture from the baseline at its own effort, discount it first by the effort ratio measured in round 0, and only then apply the screen's bar.